A hospital software developer needs a validation test that none of the built-in options covers. He worries that adding one will force him to rewrite the instructions that govern how notes are read.

It will not. The clinical-note-extract skill in Anthropic's anthropics/healthcare repository treats `check`, the schema key that says how an extracted value is validated afterward, as open-ended. It currently defines five kinds: `terminology`, `range`, `date`, `pattern` and `enum`. A check is written as `{kind, ...params}`, and the orchestrator's validation pass dispatches on `kind`. Adding a kind therefore means adding a branch to that validation pass. Nothing changes in `rules.md`, the file that the extraction workers follow, and nothing changes in the worker's contract. The worker sees a check but never runs it, so the developer's change stays in the validation pass.